**Claude Opus 4.6, fast mode and thinking display in the Go SDK**

Claude Opus 4.6 was released in the Anthropic Go SDK (`anthropic-sdk-go`) with version 1.21.0 on 2026-02-05, together with adaptive thinking. Two days afterward, version 1.22.0 (2026-02-07) enabled fast mode in `claude-opus-4-6`. The thinking display setting became generally available in version 1.27.0, which was dated 2026-03-16.